Strict initialization order and origin validation are the two things that make a Zoom Phone Smart Embed integration reliable, because both its events and its control commands travel over `window.postMessage`. That guidance comes from the partner-built Zoom plugin for Claude in the anthropics/knowledge-work-plugins repository. Its phone skill includes an example on the topic, titled Smart Embed postMessage Bridge Pattern, stored at `partner-built/zoom-plugin/skills/phone/examples/smart-embed-postmessage-bridge.md`.